To be sure that a response includes the approval status, a platform has to watch which betas accompany its request. The situation arises on the Claude API when the platform's customers, known as end customers, apply to Anthropic for zero data retention (ZDR) and the platform retrieves each user profile by ID to see the result. Certain betas cause the status to be left out. The rule covers the whole family: any beta whose name starts with `user-profiles-` stays off the retrieve request.